**Share cloud sessions** is an organization setting under **Organization settings > Data and privacy** (claude.ai/admin-settings/data-privacy-controls) that permits members to share Claude Code sessions by link. While it is off, the **Share** button on a session appears dimmed with the message "Sharing is disabled by your organization." An Owner of the organization is the person to ask to turn it on. Turning it on isn't always enough: under some compliance configurations, sessions can't be shared even with the setting enabled.